# How to Troubleshoot AskUserQuestion in a Claude Code Slash Command

AskUserQuestion is a tool that a Claude Code slash command can use to put questions to the user during execution. Each question has a set of options, every option has a label and a description, and a `multiSelect` flag controls whether several options can be chosen. The interactive-commands reference of the command-development skill (plugin-dev plugin, `anthropics/claude-plugins-official`) sorts problems with such commands into three symptoms and gives checks for each.

**Symptom 1: the questions never show up.**
1. Open the command's frontmatter and verify that `allowed-tools` includes AskUserQuestion.
2. Check that the question is written in the correct format.
3. Count the options array. It should hold 2-4 items.

**Symptom 2: the question appears but the user cannot make a selection.**
1. Read the option labels and judge whether they are clear.
2. Verify that the descriptions actually help someone choose.
3. Ask whether there are too many options.
4. Confirm that `multiSelect` is set correctly. A value of `true` allows several options to be selected.

**Symptom 3: the flow feels confusing.**
1. Cut down the number of questions.
2. Put related questions together.
3. Insert some explanation between stages.
4. Show the user their progress through the workflow.

The three symptoms point to different layers of the command. Missing questions lead to the tool permission and the question's structure. Trouble selecting leads to the wording, number and selection mode of the options. A confusing flow leads to how the questions are arranged across the whole command.